A developer at a publishing house is building a nightly job that fetches all claude.ai project identifiers and then labels each project by imprint. To keep configuration short, she plans one key with every permission that the job touches.

That design gives the tagging key far more reach than it needs. Fetching IDs through List projects in the Compliance API requires the `read:compliance_user_data` scope, and a key with that scope can read every chat, file, and project in the organization.

The right arrangement uses two keys. One holds `read:compliance_user_data` and is used to list projects and collect their `id` values. The other is the Admin API key that sets tags through the project tag endpoints (beta), and it doesn't carry the Compliance scope. Her job can pass the IDs from the listing step to the tagging step.